The `review-pr-ci` command in anthropics/claude-cookbooks opens with a step titled "Gather PR context". In it, Claude is told to get the pull request's details and its diff by running two `gh` commands, where `$ARGUMENTS` is the number of the pull request under review:

```
gh pr view $ARGUMENTS
gh pr diff $ARGUMENTS
```

This is the first of the command's four steps, and it comes before any review of the code.